Before announcing anything to her subscription-box team, Yolanda wants proof that Claude can really see their Amplitude data. She has just saved the Amplitude connector in Claude Tag and would rather not discover a problem during the weekly metrics review.

A short test question covers it. She goes to a channel where the connector is on, starts a new thread, and sends:

```text
@Claude can you reach Amplitude? List a few of our event types.
```

Once the connector is live, Claude replies with event types from Amplitude. The check is identical for both setups: the API key route (**Paste an API key**) and the sign-in route (**Sign in to Amplitude as Claude**). A new thread is the right place for it because new threads pick up the connector on their own.